Decisions, action items and key discussion points can be extracted from meeting transcripts by an agent in the Glean plugin for Claude that searches and analyzes them, named meeting-analyzer. A different input, user activity data, goes to another agent that sorts it by priority, spots patterns and extracts accomplishments. That second agent is activity-analyzer.